Priya runs a small translation agency and wrote a script that pastes whole documents into a prompt, then copies Claude's answer back into files by hand. She wants Claude to open and change the files the way one of her editors would.

The text editor tool in the Claude API fits this need. It is a tool built into Claude that lets it work with files and directories much as a person does in a standard text editor. The catch is that only the schema, the description of which operations exist and how to request them, is built in. The code that opens a file or writes a change is not supplied. Priya's developer still has to write that implementation, so that each request Claude makes through the tool is carried out on the agency's actual files.